A knitting-pattern marketplace lets shoppers ask about stitch charts in the patterns designers upload. Its developer already wrote up the known caveats of sending photos to Claude and wonders whether PDF uploads need a separate list, on the assumption that a PDF is plain text in disguise. They do not. PDF support on Claude Platform is built on Claude's vision capabilities, the same ability that lets it interpret images, and every page of a PDF is processed as an image. That is why a stitch chart can be asked about at all. It also means that whatever limitations and considerations apply to other vision tasks apply to PDFs too. The developer should carry the image caveats over to pattern files and test real charts against them before launch.